**Q: I'm new to the Anthropic TypeScript SDK. My agent should only get a database tool while the database is connected. What does the code look like?**

Create the beta tool runner (`BetaToolRunner`) with the `inline-tools-2026-09-15` beta, then call `addTools()` or `removeTools()` inside the loop that handles each message:

```ts
const runner = anthropic.beta.messages.toolRunner({
  model: 'claude-sonnet-5-6',
  max_tokens: 1000,
  betas: ['inline-tools-2026-09-15'],
  messages: [{ role: 'user', content: 'How many orders shipped late last week?' }],
  tools: [readFileTool],
});

for await (const message of runner) {
  if (database.justConnected()) {
    runner.addTools(queryDatabaseTool);
  }
  if (database.justDisconnected()) {
    runner.removeTools(queryDatabaseTool);
  }
}
```

Here `readFileTool`, `queryDatabaseTool` and `database` stand for your own tools and connection object. Keep the `betas` line: the runner doesn't add the beta for you, so you must pass it.